An intern at a community radio network built a script that turns show notes into social posts with Claude. Her internship ends next week, the producers want to keep the script, and it authenticates with a key issued to her individually.

That is a personal key, one of the API key types on Claude Platform. It has the permissions of its linked account, and it stops working when its user is removed from the organization. The day she is removed, whether in the Claude Console or through the Admin API, the script loses access.

Before then, a remaining developer should create a replacement in the Claude Console and swap it in. Two key types survive a user's removal: a workspace API key outside the Claude Code workspace, and a service account key, which works even after its creator leaves but stops if the service account is archived.